**Q: I assume I have to choose a category myself whenever I add a brand with `quickdesign spy add`. Right?**

No, choosing one is optional. When the QuickDesign CLI registers a brand in Spy Brands, its competitor ad library, QuickDesign's backend (the BFF) asks Claude Opus 4.6 to pick the most specific category for the new brand. The pick comes from a set of 20 seeded labels. If you want a particular category instead, pass the `--category` flag with either a slug or a UUID, and it overrides the model's choice:

```bash
quickdesign spy add <facebook-input> --category <slug-or-uuid> --human
```

The response also includes a `suggestedCategory` field next to the new brand row.